Windsor Social Ads is the name of the connector included in Windsor.ai for Social Ads, the Claude marketplace plugin made by Windsor.ai for creating, changing and reporting on paid social campaigns. The connector connects to mcp.windsor.ai. Its name differs slightly from the plugin's, since the connector is Windsor Social Ads while the plugin is Windsor.ai for Social Ads.